**Putting a workspace under your own encryption key by API**

An administrator who wants a Claude Platform workspace to use the organization's own encryption key can do the job programmatically: create an external key, then validate that external key, then attach it to the workspace. Those three requests belong to the Admin API, and the feature they configure is the customer-managed encryption key (CMEK). Check the offering first, because a different set of setup steps covers Claude Enterprise, Claude Platform on AWS, and Claude Models on Google Cloud (Anthropic managed).